**`cited_text` in a `content_block_location` citation**

In the Claude Messages API, the `cited_text` of a `content_block_location` citation is the full text of the cited block range, concatenated. It always equals the contents of `content[start_block_index:end_block_index]` joined together, where `content` is the cited block array. Because the text block is the minimal citable unit, the field is never a substring of a single block. `cited_text` is not counted toward output tokens, and it is not counted toward input tokens when sent back in subsequent turns.